Both `capabilities` and some of the entries inside it are optional values on a Claude Models API model object in the Anthropic Python SDK. The entire `capabilities` object can be `None`. When it is present, an individual entry such as `context_management.compact_20260112` can still be `None`. Code that reads such an entry from a model object `m` tests at each level:

```python
if caps := m.capabilities:
    compact = caps.context_management.compact_20260112
    if compact is not None:
        print(m.id, "reports this entry")
```